**Q: Would locking down IAM on just the EFS bucket be enough, or do project-wide roles matter too?**

Project-wide roles matter a great deal. For customer-owned storage on Google Cloud under Enterprise Frontier Safeguards (EFS, in beta), anyone holding Viewer on the project can download the objects in all of its buckets. That includes any Transcripts and Safety Case files, which aren't sealed, so whoever downloads them can read them. Someone with Editor or Owner can go further and change or delete objects.

Review who holds those three roles before choosing the project. The same access is the reason to put more than one Anthropic organization's storage in a single project only if you accept it.